**Q: I was going to shuffle all my chunks into one big queue before asking Claude for context. Order shouldn't matter since each call is independent, right?**

Order matters for prompt caching. Each contextualization request includes the chunk's full document, marked for caching, so chunks from the same document can reuse that cached text. To maximize cache hits, the Claude Cookbook guide "Enhancing RAG with Contextual Retrieval" (September 13, 2024) processes chunks document-by-document. Its Python code loops over documents first and over each document's chunks second:

```python
for doc in dataset:
    for chunk in doc["chunks"]:
        futures.append(executor.submit(process_chunk, doc, chunk))
```

`process_chunk` makes the Claude call for one chunk, and `executor` is a `ThreadPoolExecutor`. The first chunk writes the document to the cache and later chunks read it. The guide gives the cache lifetime as 5 minutes, so a document's chunks should be sent close together.